**Briefing: Replit's scale, as reported by Anthropic**

**Company.** Replit operates an agentic software creation platform that lets anyone build and deploy applications in natural language without coding experience. It uses Claude on Google Cloud's Agent Platform. In Anthropic's customer case study the company profile reads: industry software, size small, location North America, product Claude Platform, partner Google.

**Users.** Anthropic's case study carries two figures. Its headline says that Replit's Claude-powered AI agent has grown the audience to more than 50 million users who build applications without coding skills. Its discussion of outcomes says that the platform serves more than 40 million users. Anyone citing Replit's user count from this case study should know that both numbers appear in it.

**Revenue.** Annual recurring revenue grew from $1M to $240M as Replit's AI-native platform scaled, according to the case study.

**Scale of a single session.** The case study also illustrates scale at the level of one user working with Agent 4, Replit's AI agent. A power user produced more than 36,000 lines of production-ready code in one Agent 4 session. The result was a business operating system integrating eight admin systems with eight client portal systems, and the session involved roughly 400 minutes of autonomous runtime.

| Measure | Figure in the case study |
|---|---|
| Users, headline | 50 million+ |
| Users, outcome discussion | more than 40 million |
| Annual recurring revenue | $1M to $240M |
| Code from one power user's session | more than 36,000 lines |
| Autonomous runtime of that session | roughly 400 minutes |